A small team building a claims assistant has sketched its architecture: a vector database for semantic search, a second engine for keywords, a graph store for relationships, and the operational database that holds the actual records. The lead developer counts four sets of credentials and worries that the copies will fall out of step.

The MongoDB Atlas recipe for Claude Managed Agents in the Claude Cookbook takes a different route. It uses one MongoDB cluster, one query language and one `pymongo` connection in place of those separate systems. The reasoning is that each seam between systems adds another integration, another credential and another place where the agent's view of the world can drift.

Because the same documents can be searched by vector, by full text, by a hybrid of both, and traversed as a graph, the team's agent can search the very records it reads and writes.